Someone edits an agent in the Claude Console, which blocks the next plan for the files that manage it, yet the pull request's plan step still finishes with exit code 0. That is the expected behavior of `--dry-run` on the `ant` CLI's `ant apply`. The flag prints the plan and exits, applying nothing and leaving the `claude-lock.json` lockfile unwritten. Since success is reported even for blocked plans, reviewers need to read the printed output to spot the problem.